**Q: Claude Code ran out of context halfway through a big task. What's the difference between `/compact` and `/clear`, and will I lose my project instructions?**

Both commands deal with a full context, in different ways. `/compact` condenses the earlier part of the conversation into a summary, which frees up space so you can keep going. `/clear` starts the conversation fresh.

Your project instructions survive a `/clear`: CLAUDE.md (the file of project rules and conventions that Claude Code loads each session) stays loaded, and so do your settings.

For long tasks, split the work into steps and run `/clear` between phases. You might finish an investigation phase, clear, and then begin the implementation in a fresh conversation.